**Do wildcards mean the same thing under `skills` and `tools`?** *Also, my tools folder is still empty. Is that harmless?*

No on both counts. In an `ant apply` agent file, the field decides what a glob does:

```yaml
tools:
  - ./tools/*.json
skills:
  - ../skills/*
```

Under `skills`, the glob references each skill that it matches and passes over anything else, such as a README. Under `tools`, the matches are YAML or JSON files, not resources: `ant apply` inserts their contents, one tool or a list of tools per file, into the list where the glob sits.

The empty folder will fail. A path or glob that matches nothing is an error in either field, so leave out the `./tools/*.json` line until a tool file exists.